**Q: I'm pretty new to this. Is there a way to pull down the actual files for an old version of a Plugin in my Claude organization, not just information about it?**

There is. The Claude API has a Download Plugin Version Archive endpoint:

```
GET /v1/organizations/plugins/{plugin_id}/versions/{version}/content
```

It downloads one version's `.zip` archive, exactly as stored. You put the Plugin's ID in `{plugin_id}` and identify the version in `{version}`. One detail applies when the Plugin comes from a member's personal plugin marketplace rather than from one of the organization's own marketplaces: downloads of Plugins from members' personal plugin marketplaces can be recorded on the Compliance API activity feed.